The proxy, an orchestrator, or a directly registering runner can each be turned away during setup of the self-hosted Agent Proxy for Claude Code when its outbound address is missing from the environment's address list. Work out which machine was refused, then have its outbound address added, either by the organization admin who set the list or by your Anthropic account team. The error that reports this situation reads `source IP is not in this environment's allowed_source_cidrs allowlist`.